A find-and-replace that puts `Beta` in front of every batch-related class name looks like an easy migration for a Java developer whose news-archive headline indexer now needs a beta feature. It would be right for only half of the classes.

The indexer uses Claude's Message Batches API, which processes Messages API requests asynchronously. Its beta path in the Claude Java SDK, `client.beta().messages().batches()`, follows a two-part naming rule:

- Params classes, the ones passed in, keep their names. `BatchCreateParams` and `BatchResultsParams` differ only by package, and the beta versions live in `com.anthropic.models.beta.messages.batches`.
- Result classes, the ones that come back, gain the prefix. `MessageBatch` becomes `BetaMessageBatch`, and `MessageBatchIndividualResponse` becomes `BetaMessageBatchIndividualResponse`.

The developer therefore edits the import lines for the two params classes and renames the two result types wherever they are declared.